**The `relay authenticated|at capacity` search pattern**

The pattern `relay authenticated|at capacity` filters the tunnel client's log of a Claude Enterprise MCP tunnel on Kubernetes for one message you want and one you don't. `relay authenticated` shows that Anthropic accepted the connect token, and those lines should list your route names. `at capacity` should return no matches. A good result here still doesn't prove the domain and certificate, which takes a tool call through a connector.

```bash
kubectl -n mcp-tunnel logs -l app.kubernetes.io/component=gateway -c tunnel-client --prefix --tail=-1 |
  grep -E "relay authenticated|at capacity"
```